An IT administrator knows which group she cares about and has its identifier written down. What she lacks is the roster: she wants a script to tell her who belongs to that group.

The Claude Compliance API answers this with an endpoint called List Compliance Group Members. It is a `GET` request, and the group is named in the URL path itself through the `group_id` placeholder:

```
GET /v1/compliance/groups/{group_id}/members
```

She replaces `{group_id}` with the identifier of her group and leaves the rest of the path as written, including the trailing `/members` segment. Because `group_id` identifies the group whose members are listed, one path corresponds to one group. To see the membership of a second group, she sends the same `GET` request with that group's identifier in place of the first.